**My coworkers want to use my MCP server from the Claude app on their phones. I figured I'd just send them the code and they'd run it. Will that work?**

Sending the code won't help them there. Neither a web page nor a phone app is able to start an MCP server on someone's computer, so the Claude app on the web or on a phone needs a server that is already running somewhere it can reach. Sharing your MCP server with other people takes three things. First, run it over HTTP. Second, add sign-in. Third, host it at a public HTTPS URL, for example `https://rooms.example.com/mcp`. The Claude app can then connect to the server at that URL.